Before a conference, a technical writer named Joel prepares two questions about Model Context Protocol (MCP) tools. One concerns how returned data is spread over different fields. The other concerns why returned structures change without warning. He wants to direct each to the person driving that topic.

Both people lead the MCP Core Primitives Working Group:

| Lead | Organization | GitHub | Champions |
| - | - | - | - |
| Kurtis Van Gent | Google | @kurtisvg | Tool result shape |
| David Soria Parra | Anthropic | @dsp-ant | Tool result stability |

Joel's question about fields is a shape question and goes to Kurtis Van Gent. His question about changing structures is a stability question and goes to David Soria Parra. In the charter of 2026-11-11, both leads' terms were still to be confirmed, and the third work item, tool result audience, had no confirmed champion.